A developer behind a museum audio-guide agent is moving the whole project to Claude Fable 5.2. One experimental part, built on an early-access Claude Platform feature, is still pinned to an older model because she is unsure that the new one is accepted there.

That feature is Dreams, and the pin can be reconsidered. On November 9, 2026, the day that Claude Fable 5.2 (`claude-fable-5-2`) launched, Dreams added support for it.

Two details matter when she updates the setting. Dreams was a research preview at the time of that announcement. The announcement also named only Claude Fable 5.2; it did not mention Claude Mythos 5.2, which launched the same day. The supported models list for Dreams is the place to confirm any other model before using it.